A warehouse inventory assistant already has the standard agent tools. Its developer has added the address of the stock-lookup tool server to the agent definition and wonders whether using it means replacing the existing tools.

In Claude Managed Agents (beta, header `anthropic-beta: managed-agents-2026-04-01`), an MCP server, meaning an external tool server, appears twice in the `POST /v1/agents` body. It is declared in `mcp_servers`, and `tools` gets an `mcp_toolset` entry whose `mcp_server_name` matches the server's `name`. That entry sits alongside `agent_toolset_20260401` in the same array.

```json
{
  "name": "MCP Agent",
  "model": "claude-opus-5-6",
  "mcp_servers": [
    { "type": "url", "name": "my-tools", "url": "https://my-mcp-server.example.com/sse" }
  ],
  "tools": [
    {
      "type": "agent_toolset_20260401",
      "default_config": { "permission_policy": { "type": "auto" } },
      "configs": [
        { "name": "web_fetch", "enabled": false },
        { "name": "web_search", "enabled": false }
      ]
    },
    { "type": "mcp_toolset", "mcp_server_name": "my-tools" }
  ]
}
```